Each of Claude's build paths, namely the Messages API, the Claude Agent SDK, and Claude Managed Agents, answers the question of who runs the environment in its own way:

- **Messages API:** developers run their own infrastructure.
- **Claude Agent SDK:** developers operate the process in which the SDK runs.
- **Claude Managed Agents:** Anthropic hosts the runtime for the developer.

On the first two paths the developer does the operating, and only on the third does Anthropic host the runtime.